**Returning to a big, stale session in Claude Code**

An offer to summarize a stale, large session before re-reading it already existed for the `--resume` flag. On April 22, 2026, Claude Code 2.1.117 gave the slash command the same offer. Loading speed had improved two days earlier: version 2.1.116 (April 20, 2026) reported a gain of up to 67% on 40MB+ sessions. The slash command that both releases changed was `/resume`.